**Code review: a `create` handler for Claude's memory tool**

The Claude API memory tool lets Claude request that notes be saved in files, and the developer's code does the saving. This Python handler was submitted for review:

```python
from pathlib import Path

ROOT = Path("agent-notes").resolve()

def handle_create(tool_input):
    path = tool_input["path"]
    if not path.startswith("/memories"):
        raise ValueError("bad path")
    real = ROOT / path[len("/memories"):].lstrip("/")
    real.write_text(tool_input["file_text"])
    return f"File created successfully at: {path}"
```

**The order is right.** A `create` handler checks the path, writes `file_text` to the matching real file, and produces a short message to send back in a `tool_result` block.

**The check is too weak.** The path `/memories/../../secrets.env` passes the prefix test, yet each `..` climbs one folder and the path ends at a file of secrets. This is path traversal, and it lets Claude read, change or delete files that were never notes. A shared check should cover all four reasons to refuse:

```python
def check(command, path):
    if not path.startswith("/memories"):
        raise ValueError(f"Refused path: {path}")
    if ".." in path or "\\" in path:
        raise ValueError(f"Refused path: {path}")
    real = (ROOT / path[len("/memories"):].lstrip("/")).resolve()
    if real != ROOT and ROOT not in real.parents:
        raise ValueError(f"Refused path: {path}")
    if command in ("delete", "rename") and real == ROOT:
        raise ValueError(f"Refused path: {path}")
    return real
```

The third test resolves the real location because a symbolic link inside the folder can point anywhere. The fourth protects the memory folder itself, and every note in it, from deletion or renaming. Run the check for every command before any read, write or delete, and run it on both paths of a `rename`.

**Refusals must reach Claude.** Catch the exception and return it in a `tool_result` with `is_error` set to true. The message should name `path`, which Claude sent, and never `real`, so the true file location stays out of the conversation.